Two tools, `search_model` and `search_docs`, make up the full tool list of one Claude marketplace entry aimed at SAP Cloud Application Programming Model (CAP) work. Both names begin with `search_`, in line with the entry's stated purpose of letting users search CDS models and CAP documentation during AI-assisted development. The entry that offers this pair on claude.com is the SAP CAP MCP Server.